**`[runner:fatal]` with `runner record gone server-side` or `poll auth failed`**

A `[runner:fatal]` line containing `runner record gone server-side` or `poll auth failed` can indicate that a Claude Code self-hosted runner lost contact with Anthropic. The runner is the process that polls for and executes sessions in a self-hosted environment, in public beta on Team and Enterprise plans. When it has been out of touch for a while, for example because the host slept, it can exit the next time it reaches Anthropic. The remedy is to start the runner again. `poll auth failed` also appears after the runner's secret is revoked.